**Removing the attribution block behind a gateway**

Carlos runs his company's Claude apps gateway, which Claude Code sessions connect through. After an update he noticed an extra field in the attribution information from those sessions. He wants the whole block gone, both for engineers in Claude Code and for designers who use the Code tab in Claude Desktop.

Claude Code 2.1.299 (October 14, 2026) added a field to the attribution block in Claude Code sessions behind a Claude apps gateway. This environment variable removes the block:

```bash
CLAUDE_CODE_ATTRIBUTION_HEADER=0
```

The setting removes the block itself, not only the new field. The same release added support for turning the block off in Claude Desktop's Code tab. For those users, Carlos sets `CLAUDE_CODE_ATTRIBUTION_HEADER=0` in the `env` of the Claude apps gateway's `code` policy.